"System card" is the name of the document that reports the safety evaluations and deployment decisions for Claude Haiku 4.5. It is hosted on Anthropic's main site, at https://www.anthropic.com/claude-haiku-4-5-system-card, and not under platform.claude.com. The system card should not be confused with the system prompt, a separately published text that Claude Haiku 4.5 uses on claude.ai and the Claude apps.